**Access request: a GitHub token for a dependency-update agent on Claude Managed Agents**

*To the GitHub organization admin:*

We are building an agent on Claude Managed Agents (beta) that updates dependencies in two repositories, one public and one private. This request explains which token we need and where it goes.

*Token type.* Please issue a fine-grained personal access token limited to the minimum permissions the job requires. We do not want a token with broad access to anyone's GitHub account.

*Scopes by action.*

| Action | Scope |
| --- | --- |
| Clone the private repository | `repo` |
| Open pull requests | `repo` |
| Read or create issues, private repository | `repo` |
| Read or create issues, public repository | `public_repo` |

*Why the private repository needs the token.* Each session mounts code through a `github_repository` resource, and its `authorization_token` field is optional. If we omit the field for a private repository, the session is still created, and the clone fails afterward.

*Why the public repository needs it too.* A public repository clones with no token, and the agent can commit inside that clone. Its `git push` fails, however. Our agent has to push its changes, so both mounts will carry a token.

*Where the token is placed.* It does not appear in the agent definition, which declares the GitHub MCP server only by its URL, `https://api.githubcopilot.com/mcp/`. We pass the token as `authorization_token` on the repository resource each time we create a session, and the platform uses it to clone the repository and push to it. API responses do not echo the value back.